Before sending a long report in PDF form to Claude, a developer may want its input token estimate. The PDF has to be supplied as base64 data, just as an image would be, and it must meet the same PDF requirements as in the Messages API. Referring to it through a `url` or `file` source on a `document` block does not work here: `messages/count_tokens`, the Claude API's token counting method, responds with `invalid_request_error`.